**Prerequisites of the Eval-Driven Agent Development workshop**

The Eval-Driven Agent Development workshop in anthropics/cwc-workshops has four prerequisites: Node.js 22 or later, the `ant` CLI at version 1.6.0 or later, Docker, and `ANTHROPIC_API_KEY` set in the environment. Its CLAUDE.md file, which holds instructions for Claude, says that a request to set up the repository means checking that these are in place. Claude offers to install whatever is missing, except that for Docker it points the user to the installation website. Deploying the resources is not yet part of this step.